A support team lead copied a channel identifier out of Slack and pasted it into his request to give the escalations channel a Claude Tag Bundle. That value is the wrong one. The beta Attach Bundle endpoint of the Claude API expects `slack_channel_id` to hold the channel object's `id`, a string of 8 to 64 characters beginning with `slch_`, and not Slack's own `channel_id`. The body also needs `type` set to `"slack_channel"`. The channel must already be set up, since attaching never does that. His corrected body for `POST /v1/organizations/claude_tag/bundles/{bundle_id}/targets` has this shape:

```json
{
  "slack_channel_id": "slch_01SvpyRQK3nN6eH9uhRA7n1q",
  "type": "slack_channel"
}
```